**Q: Our support team needs to look things up in Jira through Claude, but I don't want them creating or editing anything. We're on Enterprise. Is it all or nothing per connector?**

It isn't. Open their custom role in Organization settings > Roles, select the Connectors tab, and set the Jira connector to "Custom." Jira's tools then appear as individual rows, and each one can be "Always allow," "Needs approval," or "Blocked." For your case, set `search_issues` to "Needs approval" and every other Jira tool to "Blocked." Members with that role can then search Jira, confirming each call, and do nothing else there. Check their other roles too: connector permissions add up across roles, so a second role granting more of Jira would still give them that access.